**Q: New to this. After the research demo finishes, do I need to paste the charts into a document myself?**

No manual assembly is needed. The Multi-Agent Research System, the `research-agent` demo in `anthropics/claude-agent-sdk-demos`, has a subagent called the Report Writer for that step. It creates the final PDF report with the visuals embedded and saves it in `files/reports/`. The Report Writer has five tools: `Skill`, `Write`, `Glob`, `Read` and `Bash`. Of the demo's four agent types, it is the one that has the `Skill` tool. The Lead Agent, which coordinates the run, spawns it last, after the Researcher subagents have saved their notes and the Data Analyst has generated its charts in `files/charts/`.